A permissions audit at an agricultural forecasting service stripped out a role called `anthropic-efs-ingest`. The developer assigned to the repair would like to use the occasion to rebuild everything from a different, tidier setup file.

The repair should be an exact restoration. That role is part of Anthropic's access to the company's Amazon S3 bucket, which serves as customer-owned storage for Enterprise Frontier Safeguards (EFS), a beta feature of Claude Platform. When something removes that access, the IAM roles have to come back exactly as they were.

For roles with fixed names like `anthropic-efs-ingest`, that means restoring the same setup and not moving it to a different setup file. The file that was actually deployed is the reference. The steps then depend on how the roles were created: CloudFormation, Terraform, or the company's own tooling.